**`error`, `error_description`, `state`, and `iss`: when they arrive and when they don't**

`error`, `error_description`, `state`, and `iss` are appended to your redirect URI as query parameters when a Claude Platform OAuth (beta) authorization fails. Standard RFC 6749 values include `access_denied`, for a person who declined or can't approve, and `server_error`, for a failure at `auth.claude.com` after which you ask the person to try again. An expired or already used `request_uri` sends none of them. `auth.claude.com` shows an error page instead, and your app begins a new pushed authorization request.